**Q: We're about to kick off our first legacy modernization project and I'm not sure what the first couple of weeks should even involve. What would we pick, and what would we do with it?**

In the example timeline in Anthropic's Code Modernization Playbook, weeks 1-2 go to identifying a low-risk, high-visibility legacy system. Suggested targets are batch reporting modules, standalone calculation engines or peripheral integration services. The system should be complex enough to showcase AI capabilities but isolated enough that issues won't impact core operations. During these weeks teams also conduct what the playbook calls "code archaeology": analyzing program flows, mapping data dependencies and documenting the business rules embedded in legacy subroutines.